**Keeping Engagements Apart: The matter-workspace Skill**

Lawyers in private practice, whether solo, at a small firm or at a large firm, handle many clients and matters. The regulatory-legal plugin in Anthropic's claude-for-legal GitHub repository addresses this with a skill named matter-workspace. A matter workspace holds the context of one client or engagement and keeps it separate from every other. The skill is intended for two situations: when a practitioner is working across several clients or matters, and when a substantive skill needs to know which matter it is working in.

The skill describes itself as a "thin file-management layer." Its purpose is to stop context from one matter leaking into another, and it pursues that purpose through files and a few rules written as instructions to Claude.

One rule concerns state. The plugin keeps a practice-level profile in a file called CLAUDE.md, and under the heading `## Matter workspaces` that file contains an `Active matter:` line. That line is the single source of truth for which matter is active, and no separate state file exists. The `switch` subcommand edits the line, while the `none` subcommand sets it to `none — practice-level context only`.

A second rule concerns reading. The skill instructs Claude not to read across matters unless the `Cross-matter context` setting in the same practice-level CLAUDE.md is `on`.

A third rule concerns writing. The skill tells Claude to show the user what changed and to confirm before writing.